**Is deleting thinking blocks from just the retried request enough to recover from a prefix-check 400 on the Claude API?**

It rescues one turn only. The prefix check in preserved thinking refuses `thinking` blocks when the conversation before them has changed. If your code strips those blocks in memory, retries, and leaves no trace of having done so, the next turn is rebuilt from stored history with the refused blocks back in it. That request fails the same way, and so does every turn after it for the rest of the conversation. Make the strip deterministic, so the same blocks are removed each time, and record it, so later turns never resend what was refused.